**Q: I made an artifact in Claude Code yesterday. Can my coworkers already see it, or do I have to do something first?**

They can't see it yet. Every Claude artifact starts private to the person who created it, and nothing is shared until that person shares it. This holds on all plans and wherever the artifact was made: in a chat, from a template, or in Claude Code. To let your coworkers in, you have to share it yourself and choose who can open it. One kind of item can't be shared at all: home screen widgets, which are in beta.